**Q: What fields does an MCP SamplingMessage have?**

Three. In the Model Context Protocol (MCP) 2026-07-28 schema, `SamplingMessage` describes a message issued to or received from an LLM API, so the same shape covers both directions:

```ts
interface SamplingMessage {
  role: Role;
  content: SamplingMessageContentBlock | SamplingMessageContentBlock[];
  _meta?: MetaObject;
}
```

`role` (type `Role`) and `content` are required. `_meta` (type `MetaObject`) is optional and can be omitted. The interface is listed under the `sampling/createMessage` method. Note its status before you depend on it: `SamplingMessage` is deprecated as of protocol version 2026-07-28 (SEP-2577), although it stays in the specification for at least twelve months.